Revolut X, a plugin in the Claude marketplace on claude.com, includes six market-data tools:

- `revx_get_currencies`
- `revx_get_pairs`
- `revx_get_tickers`
- `revx_get_candles`
- `revx_get_order_book`
- `revx_get_all_trades`

The listing describes the market data that the plugin helps Claude read as the live market catalog, tickers, candles, order-book depth and public trades.